**Q: We route all model traffic through LiteLLM. If I run the Claude for M365 setup wizard, what is it going to create in our cloud account? I need to list new resources in a change ticket.**

A: Nothing gets created. LiteLLM puts you on the LLM gateway path, where the Office add-in's requests route through your gateway to your chosen provider, and on that path `/claude-for-msft-365-install:setup` provisions no cloud resources. The wizard, part of the `claude-for-msft-365-install` plugin, does four things instead:

- It collects the gateway URL and token.
- It determines the API format.
- It generates the add-in manifest.
- It handles Azure admin consent.

Have the gateway URL and API token at hand before you start.